Each time the automated login test for a freight-quote dashboard runs on the build machine, the lead developer's long-lived session on her laptop dies. Both use her Claude account and the same OAuth app, with `openid email offline_access`.

This is expected with signing in with Claude, a Beta Service. A new sign-in can end the tokens from the person's earlier one when both sign-ins include `offline_access` (the scope that yields a refresh token) and contain only sign-in scopes: `openid`, `email`, `profile`, and `offline_access`. Tokens on another device are included, so the laptop isn't spared.

The two earlier tokens end at different moments. The refresh token stops working at the new sign-in's code exchange, while the access token stops within a few minutes. To get working tokens back, she signs in again on the laptop, which in turn can end the test machine's tokens.